A Claude Code cloud session on your own runner can start with one of its read-only repositories missing when the git host returns HTTP `429` repeatedly, or when your `git` wrapper exits `75` each time. The runner can leave such a repository out if no `checkout` hook is configured, except when it's the session's first repository. The log records the skip as `could not read context source`. Versions before v2.1.311 failed the session start instead. This applies to self-hosted environments, a public beta for Team and Enterprise plans.